# Textbook passage: features that remember and features that do not

Every API feature can be asked one question: once the request is finished, does anything about it have to be kept for the feature to function? Anthropic's approach to retention on the Claude API starts from that question, because different APIs and features need different amounts of storage.

Where the answer is no, and neither customer prompts nor responses need storing, the feature might be eligible for zero data retention (ZDR). The word "might" matters: needing no storage makes a feature a candidate, and the feature eligibility table lists which features each data handling arrangement covers.

Where the answer is yes, storage is unavoidable, and Anthropic designs for the smallest retention footprint possible. Three commitments define that footprint. The first limits scope: nothing is kept beyond what the feature technically needs. The second limits duration: retained data is purged on the shortest practical time to live (TTL), the period after which stored data is removed, and Anthropic aims to give customers control over how long data stays. The third limits use: retained data never goes into model training unless the customer has given express permission. The details vary by feature, so each feature's own page says what is held and gives the duration where a specific TTL applies.

Conversation content, meaning the customer's prompts together with Claude's outputs, receives particular treatment under the scope commitment: it is not retained by default. One exception depends on the model rather than the feature. Covered Models require retention for 30 days, unless the organization qualifies to use them with zero data retention.